Finding trade opportunities along an interest rate swap curve calls for three things viewed together: the swap curve itself, government yields and inflation breakevens. Anthropic's GitHub repository anthropics/financial-services holds a partner-built plugin, the LSEG Financial Analytics Plugin, that covers this task in one workflow. That workflow constructs the swap curve, adds the government and inflation overlays, and draws curve trade ideas from the result. Users invoke it as `/analyze-swap-curve`.